**Q: Honestly, I've heard multi-agent setups burn through tokens. Is that accurate, and if so, why would anyone run a supervisor with a bunch of specialists?**

It is accurate: Anthropic's "Building Effective AI Agents" guide acknowledges that multi-agent systems consume significantly more tokens than single interactions. The guide still argues that the economics favor the hierarchical approach, in which a supervisor agent delegates to specialized agents, under specific conditions. In its view, the performance gains justify the cost for high-value, complex tasks that require specialized knowledge or that exceed the context limits of a single agent. The argument is tied to those conditions, and the same guide says simple queries shouldn't trigger expensive multi-agent workflows.